Someone starting a podcast-notes app for macOS 27 wants Claude available in its Swift code and needs to know what to add to the project.

The dependency is Claude for Foundation Models, a beta package that plugs Claude into Apple's Foundation Models framework and requires Xcode 27 (beta). Installation takes three steps. First, declare it in `Package.swift`:

```swift
dependencies: [
  .package(url: "https://github.com/anthropics/ClaudeForFoundationModels.git", from: "0.1.0")
]
```

In Xcode, the equivalent is **File** > **Add Package Dependencies…**, followed by entering that repository URL. Second, list `ClaudeForFoundationModels` among the dependencies of the target that will use it. Third, import it next to Apple's framework in the Swift file:

```swift
import FoundationModels
import ClaudeForFoundationModels
```

The file can then create a `ClaudeLanguageModel` from the package and give it to a `LanguageModelSession` from the framework.